# Decision guide: run, pause, edit, or delete a Claude Code scheduled task

Controls for a Claude Code cloud scheduled task, a saved configuration that runs in the cloud (formerly a routine, in research preview), live on its detail page. Click the task in the list at claude.ai/code/routines to open it. The page displays the task's repositories, connectors, prompt, schedule, API tokens, GitHub triggers, and a list of past runs.

**You want a result now.** Click **Run now**. A run starts immediately and doesn't wait for the next scheduled time.

**You want the task to stop for a while.** Use the on/off switch at the top of the page to pause the schedule. A paused task keeps its configuration and doesn't run until you switch it back on.

**You want it to behave differently.** Open the menu next to the task's name and select **Edit**. In the **Edit scheduled task** dialog you can change the name, prompt, repositories, environment, connectors, or triggers. A new trigger is added with **+** in the **Trigger** row. Click **Save changes** to apply what you edited.

**You are working with an API token.** Token actions apply as soon as you perform them. They don't wait for **Save changes**.

**You no longer need the task.** Select **Delete** from the same menu next to the task's name.

**The task turned itself off.** This happens after a one-off run, for example. If such a task stays off for 30 days, it may be deleted automatically, so decide within that period whether you still need it.